**My understanding is that the Zoom plugin's Fast Mode Node Example only works when someone uploads a file, and a request without one fails. True?**

That's mistaken. When `req.file` is absent, the example takes a second branch meant for media that is reachable by URL. It POSTs to the same Zoom Scribe transcribe endpoint with `Content-Type: application/json` and a JSON body of `{ file: req.body.file, config }`. The `file` value comes from the caller's request body, `config` is the transcription settings object, and `token` is the signed JWT:

```js
response = await fetch('https://api.zoom.us/v2/aiservices/scribe/transcribe', {
  method: 'POST',
  headers: {
    Authorization: `Bearer ${token}`,
    'Content-Type': 'application/json',
  },
  body: JSON.stringify({
    file: req.body.file,
    config,
  }),
});
```